# Access request reply: a service identity for a sandbox worker

**Request:** "Our team runs a self-hosted sandbox worker on Claude Models on Google Cloud (Anthropic managed). It picks up work items from an environment and runs agent sessions. Please grant it `roles/claude.viewer`, the smallest predefined role."

**Reply from the platform team:**

We can't approve Viewer, because the worker would fail with it. Google Cloud IAM checks one permission from the `claude.googleapis.com` service on every API route, and a caller without that permission gets HTTP 403. Viewer holds neither `environments.processWork` nor `sessions.update`, and your worker depends on both.

`environments.processWork` alone wouldn't carry a session to the end either. The worker needs further permissions, for example:

- `skills.get`, to download the skills that the agent uses
- `sessions.get`, to read the session and its events
- `sessions.update`, to send tool results back

The events route shows where Viewer stops. `GET /v1/sessions/{session_id}/events` is checked against `sessions.get`, which all three predefined roles include. `POST /v1/sessions/{session_id}/events` is checked against `sessions.update`, which only `roles/claude.user` and `roles/claude.admin` include. A worker on Viewer could read a session's events but could never send any.

We will grant `roles/claude.user` on the Google Cloud project. Both User and Admin contain every permission that a self-hosted sandbox worker needs. Admin also adds the permissions checked on the Anthropic organization, and your request doesn't call for those.

You also asked about Viewer for two teammates who want to watch the worker's runs. That role is broader than "watching runs" suggests. Through `sessions.get`, it can read the full event history of every session, as well as event streams, resources and threads. Please confirm that you intend this scope before we add them.